**My understanding is that history.md in the employment-legal plugin only ever gets added to, with the newest entry first. Correct?**

Correct. The matter-workspace skill of the employment-legal plugin, in Anthropic's claude-for-legal repository, defines each matter's `history.md` as an append-only event log with the most recent entry at the top. A new matter's log is seeded with a single dated entry:

```markdown
## [YYYY-MM-DD] — Matter opened

Intake completed. Slug: `[slug]`. Status: active.
```

That opening entry notes that intake was completed, gives the slug (the matter's short name) and the active status, and holds any initial context worth preserving beyond `matter.md`. The template's example of such context is "Opened in response to inbound MSA draft from [counterparty]."